**Worked example: following one PDF citation from request to screen**

A developer is building a science reading tool in Python with Claude on Google Cloud's Vertex AI. The tool uses citations, the feature through which Claude reports the passages in supplied documents that support its answer.

**The request.** The message contains two PDFs and a question about the Earth. One of the document blocks is shown here, and the second follows the same pattern with its own data and title.

```python
{
    "type": "document",
    "source": {
        "type": "base64",
        "media_type": "application/pdf",
        "data": file_bytes,
    },
    "title": "earth.pdf",
    "citations": { "enabled": True }
}
```

**The citation.** Suppose one sentence of the answer draws on this file. The developer reads three fields from its citation. `cited_text` holds the exact wording Claude is referencing from the PDF, which the tool can display as a quotation. `document_index` indicates which of the two provided documents was cited. `document_title` reads `earth.pdf`, the title assigned in the request.

**The screen.** The tool places a numbered reference, [1], after that sentence and links it to the citation details. A reader who hovers over the number or clicks it sees the document and the pages Claude referenced, along with the quotation from `cited_text`. If the next sentence relies on the other PDF, it receives reference [2], and its `document_index` and `document_title` point to that second file. The reader can then compare each sentence of the answer with the passage behind it.